Mac users who want a shell alias or script to start a Claude Code session with a ready prompt need no extra URL-opening utility, because macOS includes one. A `claude-cli://` deep link describes the repository and the URL-encoded prompt, and the built-in `open` command forwards it to the registered Claude Code handler, which must already exist on that Mac.

```bash
open "claude-cli://open?repo=acme/payments&q=review%20open%20PRs"
```